**`ANTHROPIC_IDENTITY_TOKEN_FILE` and its four companions**

`ANTHROPIC_IDENTITY_TOKEN_FILE` belongs to Anthropic's Workload Identity Federation environment variables, and it outranks the `ant` CLI's configuration for Claude Models on Google Cloud (Anthropic managed). Four other variables in the group do the same. Clear all five before using `ant` (1.43.0 or later) on this platform:

```bash
unset ANTHROPIC_IDENTITY_TOKEN_FILE ANTHROPIC_IDENTITY_TOKEN \
  ANTHROPIC_SERVICE_ACCOUNT_ID ANTHROPIC_ORGANIZATION_ID \
  ANTHROPIC_FEDERATION_RULE_ID
```

Afterward, `ant auth status` should list `Google Cloud` as the active credential.